# A letter to a new teammate about our Claude streaming code

Dear Priya,

Welcome aboard. Before you edit the part of our Rust service that drafts support replies, here is how it reads a stream from the Claude API Rust SDK. We collect the text fragments into a string, using our SDK `client` and the request `params`:

```rust
let mut stream = client.messages().create_stream(params).accumulate().await?;
let mut draft = String::new();
while let Some(event) = stream.try_next().await? {
    if let Some(text) = event.text_delta() {
        draft.push_str(&format!("{text}"));
    }
}
let message = stream.final_message().await?;
```

Start with the order of the first line, which newcomers tend to scramble. `accumulate()` is called on the result of `create_stream(params)`, and `.await` comes after both. Thanks to that call, the stream assembles the final message as well as handing out events, and our last line asks for that assembled message.

Notice the `mut` on `stream` as well. Each pass through the `while let Some(event)` loop asks `try_next()` for one event and handles it. When no events remain, the pattern fails to match and execution continues below the loop.

Events don't all carry text. `text_delta()` is the SDK helper that sorts this out: it gives us `Some(text)` for an event with a text delta, meaning a new piece of the reply, and the `if let` lets every other event go by untouched.

Finally, count the `.await?` endings. There are three, one for opening the stream, one for fetching each event, and one for obtaining the complete message. Any of them can return an error to our caller, so keep that in mind when you add handling.

See you Monday,
Tomas